A bookkeeper for a landscaping crew opens the upcoming pay run to make changes and finds nobody listed in it. She also has to adjust pay for the salaried foreman.

The Gusto notes in Anthropic's small-business plugin cover both problems. A payroll whose `employee_compensations` is empty and whose `calculated_at` is null has no materialized roster, meaning its employee lines are not populated yet. It takes two `update_payroll` calls: the first passes an empty `employee_compensations` array to populate the roster, and the second carries the real change.

The foreman needs different handling from the hourly crew. According to the notes, hourly lines can be edited only for nonexempt FLSA statuses. A salaried person's adjustment goes in `fixed_compensations` instead, under an existing name. The notes also say to call `get_payroll` before `update_payroll` every time.